**Got `session.thread_status_rescheduled` on a Managed Agents stream. Did the subagent fail?**

It hit an error, but a retryable one. In a Claude Managed Agents (beta) multiagent session, `session.thread_status_rescheduled` means that the thread is rescheduling after a retryable error. A thread is the context-isolated event stream in which one agent runs. This differs from a thread ending on an unrecoverable error, which is reported as `session.thread_status_terminated`.

The related event `session.thread_status_running` means that a thread started activity. Both `session.thread_status_running` and `session.thread_status_rescheduled` arrive on the session stream with `session_thread_id` and `agent_name`, so you can see which agent is affected. In a status display, show the first as active and the second as rescheduling, and don't mark a rescheduling thread as ended.